Claude Marketplace lets a company with an Anthropic commitment put part of that commitment toward partner tools its teams already rely on, without a new budget request. Examples include Snowflake, for storing and analyzing data, and Vercel, for running apps. As of September 23, 2026, using a commitment this way was in limited preview. Customers with a commitment had to talk to their account team or submit a request to see if they were eligible.